**Glossary for database restores in self-hosted Claude Managed Agents**

**Access.** Organizations request self-hosted Claude Managed Agents from their Anthropic account team. A member of a Claude Console organization that already has access signs in at platform.claude.com and switches to that organization.

**`age`.** The encryption tool that decrypts the backup as it is loaded. A restore calls for version 1.4.0 or later.

**Backup and backup key.** A pair created together when the database was backed up. Restore commands write them as `cma_server-<old-version>.dump.age` and `cma-backup.agekey`, and the operator substitutes the real paths for both.

**Current database.** The database the deployment is using when the restore begins. It remains on disk until the operator deletes it, so the host needs room for two databases.

**Idle cleanup.** A setting that must be turned off before the restore starts.

**Old release and new release.** In a rollback, the old release is the one the backup came from and the new release is the upgrade being abandoned. The old release's archive and settings have to be prepared in advance. A restore is also possible with no change of release, in which case both words point to the release you run. Client writes made since the backup started are discarded in that case too.

**Workload authorization grants.** A restore can remove the credentials of these grants. Deployments that use them should read the rollback rules for grants before doing anything else.